Prompt injection flagging, in Claude API tool use, shows up as one of two symptoms: Claude refuses to act on a tool result, or it asks the user to confirm instructions that came from that result. The likely cause is that the developer's own instructions are being delivered inside the `tool_result` content, the block that returns a tool's output. Claude is trained to handle instructions in that position as potentially untrusted third-party content.